Every time Hannah edits the prompt behind her recipe-summarizing feature, she pastes in the same three recipes and judges the results by eye. She cannot tell whether a change made things better overall.

Measuring a prompt more systematically is the subject of the "Prompt evaluation" module in the Claude Academy course "Claude on Google Cloud", which teaches using Claude through Vertex AI. An eval is short for an evaluation. After an introductory lesson, the module presents "A typical eval workflow", then "Generating test datasets" and "Running the eval". It then covers two ways of scoring results, in "Model based grading" and "Code based grading". The dataset lesson speaks to Hannah's three-recipe habit, and the two grading lessons speak to her judging by eye. The module ends with a quiz on prompt evaluation.